Alternative investments brief, a skill in the Claude for Financial Advisors plugin from Anthropic, produces a meeting-ready summary of a household's alternative investments. It pulls those investments from iCapital or Addepar and shows them alongside the rest of the portfolio. The skill takes the place of an advisor reconciling separate statements by hand.